**Three left-button clicks in the Claude API computer toolset**

To press the left mouse button three times in one action, the beta Messages API for Claude offers a dedicated computer tool. The click location can be given as an (x, y) pixel coordinate, or `coordinate` can be left out, in which case the action applies wherever the cursor currently sits. The tool that does this is named `triple_click`, and the object describing its input is `BetaComputerTripleClickInput`.

```
input: BetaComputerTripleClickInput
name: "triple_click"
toolset_name: "computer"
```